**Estimation memo: budgeting a flight-rebooking agent that calls many tools**

*Workload.* The agent runs on the Messages API. It looks up a booking, searches for alternatives and checks seats, and every move depends on what the previous tool returned. Agents of this shape are affected by interleaved thinking, which is Claude's reasoning between tool calls. Reasoning that shows up midway through our test loops is that feature at work.

*Flaw in the first draft.* The draft assumed one round of thinking per turn, at the start. That describes Claude without interleaving. With it, thinking can recur after each result, ahead of the next call or the final answer. The count is not ours to fix: the feature is part of adaptive thinking, so the model determines when a result needs more thought.

*Revisions.* Both the cost estimate and the output limits have to allow for these extra rounds. Each round is billed as output and then as input for the remainder of the turn. `max_tokens` applies per request and does not bound the whole loop, while a task budget gives Claude a target for the turn.

*Models for which this memo holds.*

- Claude Opus 4.6, 4.7, 4.8, 5, 5.5, 5.6
- Claude Sonnet 4.6, 5, 5.5, 5.6
- Claude Haiku 5.5
- Claude Fable 5, 5.1, 5.2
- Claude Mythos 5, 5.1, 5.2 and Mythos Preview

Claude Opus 4.5 and Claude Haiku 4.5 also support interleaving, but only through the deprecated extended thinking together with the beta.